Femi maintains a team's build pipeline. The new agent stops to ask a person for a verdict, and nobody is at a keyboard when the tests run overnight.

The Claude Cookbook's MongoDB Atlas fraud-review example for Claude Managed Agents handles this with an `AUTO_APPROVE` flag in its own Python code. With the flag set, a stand-in reviewer concurs with the agent's recommendation, except on seeded override IDs (`txn-review-struct`), where it flips the verdict so that a differing human decision is visible. Without the flag, the person is prompted inline to approve or reject.

```python
OVERRIDE_IDS = {"txn-review-struct"}

def resolve_human_decision(recommendation, *, auto_approve, override_ids, txn_id) -> str:
    opposite = "reject" if recommendation == "approve" else "approve"
    if auto_approve and txn_id in set(override_ids):
        return opposite
    return recommendation
```

Femi's resolver calls this function when `AUTO_APPROVE` is set and falls back to `input()` otherwise.